The deal-tracker skill's weekly review, defined in Anthropic's investment-banking plugin (GitHub repository anthropics/financial-services), includes a pipeline summary beside the per-deal updates. The summary covers four things: total active deals by stage, deals at risk, new mandates or pitches in the pipeline, and expected closings this quarter. The skill gives missed milestones and stalled processes as the signs of a deal at risk.